**`claude agents --json`**

`claude agents --json` is a Claude Code shell command that prints sessions as a JSON array and exits, without opening agent view, the research-preview screen for background sessions.

```bash
claude agents --json
```

The array covers two groups. The first is every session with a running process. The second is background sessions whose state is `working` or `blocked` but that have no running process. If several machines or containers share one `~/.claude` directory, a running session can be missing from the output.